**If my agent gets prompt-injected, can it dump the secrets I stored for it?**

*I'm using Claude Managed Agents with a vault. What stops malicious text from convincing the agent to print my tokens?*

The tokens aren't there to print. A vault is the Managed Agents credential store, and its credentials are never placed in the sandbox where the agent's code runs. Anthropic-side proxies add them after a request has left the sandbox. This is a deliberate security boundary: code running in the sandbox, including anything the agent writes itself, cannot read a vaulted credential even under prompt injection. One exception applies. If a service sends the credential back in a response, that response enters the sandbox and the secret can be read there.